A customer of Dmitri's online bike shop received the same refund twice. His backend performs the refund whenever the agent pauses and asks for it, looping over every pending request it finds in each pause notice.

The agent runs on the Claude API's Managed Agents beta. When it is blocked on client input, it emits `session.status_idle` with a `requires_action` stop reason, and `event_ids` holds the ids of the events it is waiting on. Several idle events can list the same id, so a client must execute each call only once. A small Python guard does it, given an idle event parsed from `GET /v1/sessions/{session_id}/events`:

```python
handled = set()

def new_ids(event):
    reason = event["stop_reason"]
    if reason["type"] != "requires_action":
        return []
    fresh = [i for i in reason["event_ids"] if i not in handled]
    handled.update(fresh)
    return fresh
```

Dmitri's refund code then acts only on the ids this function returns.